A technical lead at a game studio wants traces from only two of the studio's workspaces to reach her monitoring collector. The rest should stay out of that feed.

In the Anthropic Terraform provider, the `workspaces` attribute of `anthropic_telemetry_destination` sets which of the organization's workspaces a destination covers. It has three optional nested blocks: `all`, `include` and `exclude`. She needs `include`, with her two real IDs in place of the placeholder:

```terraform
resource "anthropic_telemetry_destination" "example_telemetry_destination" {
  endpoint_url = "https://gateway.example.com"
  workspaces   = { include = { workspace_ids = ["wrkspc_..."] } }
}
```

`include` and `exclude` each take `workspace_ids`, a set of at most 100 workspace IDs in the form `wrkspc_...`. The order of the IDs does not count. An empty list has opposite effects in the two blocks: without IDs, `include` covers no workspace and `exclude` covers all of them.